# Decision guide: readiness handling for a Claude apps gateway during Postgres outages

A readiness probe tells an orchestrator whether a Claude apps gateway replica should receive traffic. There are three ways to arrange it.

**Keep the default `/readyz` behavior.** Once Postgres is unreachable, every replica turns not-ready at the same time. If only ready replicas get traffic, all requests fail until the database recovers, even inference the gateway was still able to serve. Liveness on `/healthz` is unaffected. This choice fits teams that accept an interruption for the length of the outage.

**Add a readiness grace period.** Setting `store.readiness_grace_seconds` lets `/readyz` keep reporting ready for up to that long after the store stops answering. Choose it to carry signed-in developers through a short outage such as a database failover, with a value longer than the failover, for example `300`. The gateway server needs Claude Code v2.1.282 or later. An older gateway refuses to start if the key is present, so upgrade all replicas first.

**Point the readiness probe at `/healthz`.** Replicas stay in service through the outage, but this endpoint never reports not-ready. A replica whose Postgres connection fails to come back still passes the probe.

A second decision concerns spend limits while replicas remain ready without a database:

| Mode | Result until Postgres recovers |
| - | - |
| Fail open (default) | Inference flows and is unmetered |
| `enforcement.fail_closed_on_error: true` | Signed-in developers' inference is refused with `429` `spend limit unavailable`, even though readiness still passes |

With spend limits on and fail-open in effect, use the smallest grace period that covers the failover.